**Which identity providers can sign our people in to Claude connectors?**

Okta is the supported one, and more identity providers are coming soon. This concerns IdP-managed auth, the generally available identity source for Enterprise-managed auth on Team and Enterprise plans. It requires SSO with a supported identity provider, and that provider controls who gets access. If you don't use a supported provider, consider Claude-issued auth, which is in beta. It uses no identity provider, so there's no identity provider setup. Claude signs in current members of your organization instead, though only for connectors whose provider supports Claude-issued auth.